`THREAT_MODEL.md` is the file where the Claude Cookbook vulnerability detection agent (April 22, 2026) saves its refined threat model. In the sample run with the Python Claude Agent SDK and `claude-opus-4-7`, the interview turn of the `ClaudeSDKClient` session wrote it to the target directory with the built-in Write tool. The earlier bootstrap turn had only read `canary.c` and printed a draft. The session's options allowed writing; `TARGET_DIR` is the target directory and `ENGAGEMENT_CONTEXT` the text recording the assessment's scope:

```python
tm_options = ClaudeAgentOptions(
    model="claude-opus-4-7",
    cwd=str(TARGET_DIR),
    system_prompt={"type": "preset", "preset": "claude_code", "append": ENGAGEMENT_CONTEXT},
    allowed_tools=["Read", "Write", "Edit"],
    disallowed_tools=["Bash"],
    permission_mode="acceptEdits",
)
```